**`403 Forbidden` with an HTML body in Claude Code behind an LLM gateway**

A `403` response with an HTML body such as `403 Forbidden`, combined with LLM gateway logs that show no request received, indicates that the request was stopped before the gateway. A web application firewall or reverse proxy in front of it blocked the request body. Claude Code prompts include XML-style tags and source code, and this content matches cross-site-scripting body rules. For that reason a short curl test to the same gateway passes while a real Claude Code session is rejected.